`anthropic.BetaSessionDeleteParams{}` is the third argument when the Anthropic Go SDK deletes a Claude Managed Agents session (beta). It is passed empty to `client.Beta.Sessions.Delete`, following the context and the ID of the session to remove. The call returns a result and an error; the example discards the result and checks the error.

```go
_, err = client.Beta.Sessions.Delete(ctx, session.ID, anthropic.BetaSessionDeleteParams{})
if err != nil {
    panic(err)
}
```